`compose.config.oidc.yaml` replaces `compose.config.yaml` as the file to edit for server settings after you restart the self-hosted Claude Managed Agents Docker Compose stack with the mock sign-in provider. That provider is the release's single sign-on stand-in for trying the console, for throwaway data only. Make your edit, and then restart the server:

```bash
docker compose restart cma-server
```

If the terminal is a new one, first run `export COMPOSE_FILE=docker-compose.yml:docker-compose.oidc.yml` in it.